**Q: If a vendor's DPA never says when they'll report a breach or whether they'll delete our data, does dpa-review ask for proof of deletion as well as a promise? I believe it does.**

That's right. The dpa-review skill in the privacy-legal plugin of Anthropic's claude-for-legal repository treats both omissions as gaps in its controller-side review of a vendor's Data Processing Agreement. Without a deletion commitment, data "lives forever," so Claude requires the team's playbook position on deletion plus certification on request. Without a breach notification timeline, the vendor could report whenever it chose. For that gap, Claude first researches the applicable regulatory floor and then requires the playbook position on breach notification timing.